A war-novel research companion holds long conversations with authors. When `claude-sonnet-5-5` refuses one turn and a backup model answers, the developer's code treats the problem as solved and drops the backup setting from the next request.

With server-side fallback, a beta Claude API feature that uses the header `server-side-fallback-2026-07-01`, the better move for spend is to keep sending the `fallbacks` field on later turns. Sticky routing then skips the first model, so the app doesn't pay for an attempt that is likely to be declined. An attempt skipped by sticky routing is not billed, and the attempt that answers is billed at its own model's prices.

One detail belongs in the cost model. Fallback credit, which the API applies by showing cache reads in place of cache writes on a fallback attempt's usage entry, is not given to a turn that sticky routing served.